**Result, response, then the user's message**

A three-step sequence is recommended for one model when an async tool's output and a new user message are both ready after Claude ended its turn. The application sends the output in a request without the user's text, receives Claude's response, and then sends what the user wrote. Putting both in one message makes this model more likely to disregard the delayed output. On the Claude API, the model in question is Claude Haiku 5.5.